# Case study: removing shared state from an async Python client with Claude's memory tool

The Claude Cookbook "Memory & context management with Claude Sonnet 4.6", published May 22, 2025, demonstrates the memory tool (`memory_20250818`) across separate conversations. The memory tool lets Claude write notes to files under a `/memories` directory, implemented on the client side, so that later conversations can read them.

In Session 2 of the demo, Claude ran with the system prompt "You are a code reviewer." in a new conversation, read `/memories/review.md` from an earlier review of a multi-threaded web scraper, and was asked to review an async Python API client built on `aiohttp`. The client gathered its output in the instance variables `self.responses` and `self.error_count`. This is shared mutable state: data that several concurrent tasks can reach and change.

Claude's corrected version dropped those variables. The method `fetch_all()` now hands every result straight back to the caller:

```python
async def fetch_all(self, endpoints: List[str]) -> List[FetchResult]:
    async with aiohttp.ClientSession() as session:
        tasks = [self.fetch_endpoint(session, endpoint) for endpoint in endpoints]
        # gather() returns results in order and handles all concurrency
        results = await asyncio.gather(*tasks)
        return results
```

One `aiohttp.ClientSession` is opened and one coroutine is built per endpoint with `fetch_endpoint()`, the method that fetches a single endpoint and returns a `FetchResult` dataclass object. `asyncio.gather(*tasks)` then runs the coroutines concurrently and collects their return values into a list.

The change also made the client reusable. In the original design, Claude noted, calling `fetch_all()` twice would mix the results of both calls and require a manual reset in between. The fixed `AsyncAPIClient` stores only its `base_url`, so `fetch_all()` can safely be called several times on the same instance.